Two restrictions travel together on some of the Claude models that can answer without reasoning first. One sets a maximum: no-thinking requests on the Messages API work at `high` effort or lower and not above. The other fixes the level, since effort can't be adjusted midway through a conversation on those models. This pair is the effort limit on turning off thinking. It applies to several models, and Claude Platform's Thinking configuration page identifies them under "Thinking types by model".